The HIPAA status of Claude Managed Agents self-hosted sandboxes (beta) is "Not eligible". This is not particular to self-hosting: the ineligibility applies to all Managed Agents sub-features. Self-hosted sandboxes keep tool execution, files, and network egress in your own infrastructure while Anthropic runs the agent, and they share the HIPAA status of the rest of Managed Agents. The Legacy ZDR exception that exists for zero data retention has no HIPAA counterpart.